**Extracting named values from claims is not yet available**

Pulling named values out of claims with CEL expressions cannot yet be configured when updating a workload identity federation rule in the Claude API. A request that supplies a non-empty `{name: expr}` map fails with a 400 error. The field intended for this purpose, where null is the value for clearing the expressions, is `attributes` in the Update Federation Rule body at `POST /v1/organizations/federation_rules/{federation_rule_id}`.